**Q: Where do deny rules go in openshell-policy?**

Deny rules belong in the ceiling only, according to the `openshell-policy` quickstart in anthropics/claude-quickstarts. The ceiling is the signed file that caps an agent's network access in NVIDIA OpenShell. Give each deny rule both a method and a path, because every proof against a ceiling fails if the ceiling has one without both.

In an agent's proposal or a starting grant, the `agentpolicy` tool drops `deny_rules` before the proof. The OpenShell 0.1.2 prover would subtract them, including one with no path, which OpenShell does not enforce. With the denies removed, the proposed or granted rule has to fit inside the ceiling on its allows alone.